Anthropic's webinar "Unified Claude: What it means for admins" deals with unified Claude, the combination of Chat and Cowork into one Claude experience. Its topics include how unified Claude simplifies the governance experience for admins and how to run a security review for the unified Claude experience. It also covers the rollout timeline and what admins can do now to prepare.